**Set `ANTHROPIC_BASE_URL` to our gateway, but Claude Code still hits my claude.ai subscription limits. Isn't the URL enough to switch billing?**

The URL alone changes where requests go, not which credential is active. If `ANTHROPIC_BASE_URL` is the only thing you set, with no gateway credential and no company sign-in, Claude Code keeps using your saved claude.ai login. Your requests do travel through the gateway, yet the subscription's usage limits and billing still govern them. Connecting with a gateway credential produces the other outcome: usage is then billed to your organization's provider account at API rates, and your claude.ai subscription isn't used or charged.